**How to add the claude-code-security-review action to a repository**

These steps install anthropics/claude-code-security-review, a GitHub Action that uses Claude Code to review pull requests (PRs) for vulnerabilities. The README recommends the Claude Security plugin's GitHub Action instead.

1. Limit the action to trusted PRs. It is not hardened against prompt injection attacks and should only review PRs you trust. The README recommends turning on GitHub's "Require approval for all external contributors" option, so that workflows run only after a maintainer has reviewed the PR.

2. Prepare the key. The input `claude-api-key` is the only required one and has no default. It takes an Anthropic Claude API key, which needs to be enabled for both the Claude API and Claude Code usage. The workflow below reads it from `secrets.CLAUDE_API_KEY`.

3. Save the Quick Start workflow as `.github/workflows/security.yml`:

```yaml
name: Security Review

permissions:
  pull-requests: write  # Needed for leaving PR comments
  contents: read

on:
  pull_request:

jobs:
  security:
    runs-on: ubuntu-latest
    steps:
      - uses: actions/checkout@v4
        with:
          ref: ${{ github.event.pull_request.head.sha || github.sha }}
          fetch-depth: 2
      
      - uses: anthropics/claude-code-security-review@main
        with:
          comment-pr: true
          claude-api-key: ${{ secrets.CLAUDE_API_KEY }}
```

4. Check the parts. The trigger is `pull_request` and the job runs on `ubuntu-latest`. Two permissions are granted: `pull-requests: write`, which the action needs in order to leave PR comments, and `contents: read`. The first step, `actions/checkout@v4`, sets `ref` to the PR's head SHA or else `github.sha`, with a `fetch-depth` of 2. The second step runs the reviewer from `@main` with `comment-pr` set to `true`.